# Worked example: choosing an Anthropic PHP SDK version from a wish list

A PHP team pinned to version 1.21.0 of the Anthropic PHP SDK writes down what its various services want, then looks for the lowest version that covers everything.

**Wish 1: recognize IAM user and root user callers for Amazon Bedrock.** These caller types were added in 1.22.0, released on 2026-12-16. The minimum so far is 1.22.0.

**Wish 2: reach `beta` from the Foundry and Bedrock Mantle clients.** Both clients gained `beta` in 1.24.0 on 2026-12-21, which raises the minimum to 1.24.0.

**Wish 3: have the model names `claude-opus-5-6` and `claude-sonnet-5-6` in the SDK.** They were also added in 1.24.0, so the minimum holds. That release brought the `schema_enforcement_failed` stop reason and thinking titles (beta) as well, and the team adds the new stop reason to the cases its response handler covers.

**Wish 4: manage Academy enrollments from an internal tool.** Support for Academy enrollments was another 1.24.0 addition, and nothing changes.

**Wish 5: resume stopped turns.** Version 1.25.0, dated 2026-12-22, introduced `BetaAutoResumeMiddleware` for resuming stopped turns and let threads resume a turn from its token. Either feature lifts the minimum to 1.25.0.

**Result.** The first four wishes are met by 1.24.0, and only the fifth calls for 1.25.0. The team evaluates each wish separately: `beta` appearing on the Foundry and Bedrock Mantle clients and the two models entering the SDK were distinct additions that happened to share a release.